**Activating multilingual support in Claude Managed Agents**

*A colleague told me Claude Managed Agents work only in English until you activate language support somewhere. We're about to build an agent for Japanese-speaking staff. What do I have to turn on first?*

Your colleague is mistaken, and there is no activation step. Claude Managed Agents has multilingual support always on, the same as the Messages API. It covers all models on the platforms that list it for Managed Agents: the Claude API, Claude Platform on AWS, and Claude Models on Google Cloud (Anthropic managed). Put your effort into the prompts instead. State explicitly which input and output languages you want, because that improves reliability, and submit the Japanese text in its native script rather than as a transliteration.